**Q: My script keeps parsing prose out of `claude -p`. Is there a way to get data in a fixed shape?**

Pass a JSON schema together with the JSON output format. In Claude Code headless mode, combining `--output-format json` with `--json-schema` constrains Claude's output to match your schema. The matching object appears in the `structured_output` field of the JSON response.

```bash
claude -p "Extract the exported function names from src/core/style.js" \
  --output-format json \
  --json-schema '{"type":"object","properties":{"functions":{"type":"array","items":{"type":"string"}}},"required":["functions"]}' \
 | jq '.structured_output.functions'
```

Here `jq` pulls out a clean array of function names, which you can pipe into a database or another script.